**My UI offers "keep", "edit" and "remove" for a Claude Tag Bundle's instructions. How does each map to the request body?**

Each choice matches one state of the `instructions` field (`Instructions` in C# and Go) in an Update Bundle request to the Claude Tag API, which is in beta for Claude Enterprise organizations only.

- **Keep:** leave `instructions` out of the body, and the stored instructions stay as they are.
- **Edit:** send the new text, which replaces the old text.
- **Remove:** send an empty string.

```json
{"instructions": ""}
```

A JSON `null` also clears the instructions when it reaches the API. The trouble is that some clients drop a `null` field before sending, which turns your "remove" into a "keep". An empty string avoids that problem, so use it for clearing.